**get_consensus_estimates_from_identifiers in the S&P Global earnings preview**

`get_consensus_estimates_from_identifiers` is called for the subject company and for each peer in Phase 3 of `earnings-preview-single`, a skill in the S&P Global plugin in anthropics/financial-services. With the parameters shown below, it returns consensus mean earnings-per-share (EPS) estimates for the next 4 quarters:

```
get_consensus_estimates_from_identifiers(identifier='D',period_type='quarterly',num_periods_forward=4)
```

Adding those four quarterly estimates together gives NTM EPS, where NTM stands for Next Twelve Months.